**Targeted malware and the summarization problem: the Stairwell case**

Traditional security tools easily detect common malware, that is, widely used malicious software. Anthropic's case study of Stairwell describes a new breed of cyber threat that departs from this pattern: attackers create custom attacks aimed at specific companies. Ben Smith, VP of Engineering at Stairwell, illustrated the attacker's motive with a financial example: "If you're a bank, it's worth an attacker's time to make special malware just for you."

According to the case study, this targeted approach overwhelms traditional defenses. Gathering information is not the obstacle, since security teams can collect vast amounts of data about potential threats. Their struggle is to quickly identify the most critical issues and act on them. Smith stated the difficulty for his own company in one sentence: "Our number one problem is simplifying and summarizing complex data."

Stairwell, a small cybersecurity firm in North America that uses the Claude Platform, applies Claude to this problem. Claude analyzes and summarizes complex security data, which helps Stairwell protect companies from sophisticated threats and gives those companies the confidence to know if, when, and where malware has ever been on their systems.

One form that this work takes is what the case study calls Security Reporting. Claude transforms raw security data into accessible reports that help teams quickly understand and respond to threats. The case study, which names no particular Claude model version, says that this capability proved crucial in Stairwell's work protecting presidential campaigns and critical infrastructure.